**Our gateway exposes a model ID like `claude-sonnet-latest` that Claude Code doesn't recognize. Will `CLAUDE_CODE_MAX_CONTEXT_TOKENS` set its context window?**

Yes, on Claude Code 2.1.325 and later. That release extended the `CLAUDE_CODE_MAX_CONTEXT_TOKENS` environment variable so that it also sets the context window for unrecognized model IDs beginning with `claude-`. A gateway's `claude-sonnet-latest` is exactly the kind of ID the changelog gives as an example. The extension is tied to that prefix, so check that your gateway's ID starts with `claude-`.